**My validation hook crashed and the action went through anyway. Can I make Claude Code fail closed?**

Yes, as of Claude Code 2.1.295, released October 8, 2026. That version added `onFailure: "block"` for command hooks and HTTP hooks. When a hook carries this option, three kinds of failure block the action: the hook can't start, the hook times out, or the hook exits with an unexpected code. Without the option, a failure like that lets the action through, which matches what you saw. Add `onFailure: "block"` to each command or HTTP hook that acts as a gate, and run `claude --version` to confirm you are on 2.1.295 or later.